# Troubleshooting `organization_id` errors on Get Plugin Marketplace

This entry covers `GET /v1/organizations/plugin_marketplaces/{marketplace_id}` in the Claude Plugins API. The endpoint's optional `organization_id` query parameter names the organization to read.

**The response is a 400.** Look at the format of `organization_id`. The endpoint takes either the organization's UUID or its ID with the `org_` prefix, and any value that is neither produces a 400.

**The response is a 404 and `organization_id` is well formed.** Three causes tied to this parameter are possible.

1. *The key may not read other organizations.* Reading a child organization requires a `read:org_audit` or `read:compliance_org_data` key created for all of a parent organization's linked organizations. Every other key may pass only its own organization's ID, and naming a different organization yields a 404.
2. *The organization is outside the key's parent.* Even a qualifying key gets a 404 for an organization that is not a child of that key's parent.
3. *The Plugins API is unavailable in the target organization.* This case also returns a 404. The API is limited to Claude Enterprise organizations. It excludes Claude Platform (Claude Console) organizations and any organization with HIPAA readiness enabled.

**The request has no `organization_id` at all.** Check whether the key belongs to an organization. The parameter is optional in general, but a key with no organization of its own has to include `organization_id` on every call to this endpoint.